**How is-this-a-problem closes**

`is-this-a-problem`, a triage skill in the product-legal plugin of Anthropic's claude-for-legal repository, instructs Claude to end with a next-steps decision tree, a set of options defined under `## Outputs` in the plugin's CLAUDE.md. The five default branches are draft the X, escalate, get more facts, watch and wait, and something else. The skill calls them "a starting point, not a lock-in" and has Claude customize them to what it just produced. It adds: "The tree is the output; the lawyer picks."